# Study exercises: interpreting Claude cost measurements

**Exercise 1.** Claude Opus 5.5 ran a SWE-bench Pro subset under three effort policies (effort governs thinking, tool calling, and self-verification). Everything at `high` solved 95.3% for $0.29 USD per task. Starting at `medium` and re-running failures at `high` solved about 97% for about $0.24 USD. Starting at `low`, where 13% of tasks failed, solved about 97% for about $0.17 USD. Must the failed first attempts be added?

*Answer.* No, the re-run costs already include them. The `low` policy costs a little over half of all-`high`.

**Exercise 2.** On Anthropic's internal repository-task benchmark at default effort, did a smaller `max_tokens` (the cap on one response) make solved tasks cheaper? Costs are at list prices.

| Model | Cap | Ended by cap | Solved | Per solved task |
| --- | --- | --- | --- | --- |
| Claude Opus 5.5 | 16,384 | 25% | 57.6% | $5.38 USD |
| Claude Opus 5.5 | 64,000 | 0% | 75.6% | $5.38 USD |
| Claude Fable 5.2 | 16,384 | 85% | 20.3% | $27.96 USD |
| Claude Fable 5.2 | 64,000 | 2% | 77.4% | $24.42 USD |
| Claude Fable 5.2 | 128,000 | 0% | 78.2% | $24.52 USD |

*Answer.* It did not. The cost stayed equal for Claude Opus 5.5 and rose for Claude Fable 5.2, and both solved fewer tasks. Read within each model, because the two were measured in separate runs.

**Exercise 3.** A bug-report triage agent on an earlier Claude model cost $0.49 USD per run with a one-line answer, $0.57 USD with two lines, and $1.40 USD with a six-section memo. Scores ranged from 78% to 85% correct. Which format is most accurate?

*Answer.* None stands out, since the scores are within run-to-run noise. Format moved cost much more than accuracy, so request the answer you will read.